Users of a travel itinerary builder stare at a spinner while the model reasons about flights and hotels. The developer has been rotating canned phrases such as "Working on it" on a timer, but they have no connection to what the model is really doing.

Thinking titles fit this need. When a request sets `display: "titles"`, Claude Sonnet 5.6 can stream short titles that state what it is working on. The itinerary builder can show each title as it arrives, giving travelers real progress in place of the canned text.

Two conditions apply. The titles replace the thinking summary, so an interface that chooses titles shows those and not the summary that `display: "summarized"` provides. Thinking titles are also a beta feature, available on Claude 4 and later models.